Priya maintains a Go service that schedules large jobs against Claude, and she keeps her organization's throughput ceilings in a hand-edited file that drifts out of date. She wants the service to fetch those values itself.

The Anthropic Go SDK (anthropic-sdk-go) has a beta method for this, `client.Beta.Organization.RateLimits.List`, which lists the rate limits of the organization. It takes a context and an `anthropic.BetaOrganizationRateLimitListParams` value, and it sends GET /v1/organizations/rate_limits.

```go
// client is the SDK client, ctx is a context.Context
// query is an anthropic.BetaOrganizationRateLimitListParams
page, err := client.Beta.Organization.RateLimits.List(ctx, query)
if err != nil {
	return err
}
```

Here `page` has the type `*pagination.PageCursor[anthropic.BetaOrganizationRateLimit]`. `List` is the only method on the organization-level `RateLimits` resource, so Priya can read the limits there but finds no method on that resource that changes them.